Some matters need individualized attention instead of a templated reply, and a legal response template should spell out both the situations it must not be used for and the characteristics that signal such a matter. These conditions have to be specific, because vague ones are not useful. They are called escalation triggers, and defining them is a step in the Template Creation Guide of the legal-response skill (`/legal-response`) in Anthropic's Legal Productivity Plugin.